# Decision guide: which executor runs async stream handlers in the Anthropic Java SDK?

When a Java application streams a Claude response asynchronously, the handler passed to `subscribe()` is called for each chunk of the response, and it runs on a `java.util.concurrent.Executor`. The Anthropic Java SDK offers three choices.

**Keep the default when you have no threading requirement.** Every client has its own cached thread pool for async streaming, which keeps the calling thread unblocked. No configuration is needed.

**Pass an executor to `subscribe()` when a single stream needs different treatment.** The executor goes second, after the handler. Here `client` is an `AnthropicClient`, `params` is a `MessageCreateParams`, and `IO.println()` is the JDK 25 form of `System.out.println()`:

```java
Executor executor = Executors.newFixedThreadPool(4);
client.async().messages().createStreaming(params).subscribe(
    chunk -> IO.println(chunk), executor
);
```

**Set `streamHandlerExecutor` on the builder when the choice should apply across the client.** This configures async streaming globally for that client:

```java
AnthropicClient client = AnthropicOkHttpClient.builder()
    .fromEnv()
    .streamHandlerExecutor(Executors.newFixedThreadPool(4))
    .build();
```

| Need | Choice |
| --- | --- |
| Non-blocking streaming with no setup | Default per-client cached pool |
| A custom executor for one stream | Second argument of `subscribe()` |
| A custom executor for the whole client | `streamHandlerExecutor` |

One combination causes trouble. The client also has a completion executor, set with `completionExecutor`, that starts async requests and processes their responses. An async stream occupies a `streamHandlerExecutor` thread until it ends, so handing one bounded executor to both settings lets a few streams take all its threads and delay other async calls.